`allowed_domains` and `blocked_domains`, the host filters in the `web_fetch` config of the Anthropic Terraform provider's `anthropic_beta_bedrock_agent` resource, follow the same format rules. Every entry is a plain hostname like "docs.example.com", written without a scheme, port or path. A list holds at most 64 entries. An empty list is rejected, so a filter with no entries is omitted instead. The two lists cannot be combined.

```terraform
tools = [{
  agent_toolset_20260401 = {
    configs = [{ web_fetch = { allowed_domains = ["docs.example.com"] } }]
  }
}]
```